**Listing a Claude Code plugin that ships as an npm package**

A marketplace maintainer can identify an npm-distributed Claude Code plugin in three ways: by plain registry name (`@<SCOPE>/<NAME>`), by name plus version (`@<SCOPE>/<NAME>@2.0.0`), or by an `https` link to the tarball file. Any of these is written in `package`. When the package lives somewhere other than the default registry, that registry's URL is written in `registry`, and a plain name can be paired with `version`. Together the three fields make up the `npm` plugin source, the object in a `marketplace.json` entry that says where to fetch the plugin.